A chief investment officer has two minutes before a morning meeting and wants the verdict on a bond futures trade first, with the supporting numbers available if someone challenges it.

The report from `/analyze-bond-basis`, a command in the partner-built LSEG Financial Analytics Plugin in Anthropic's anthropics/financial-services repository, is arranged that way. The command tells Claude to lead with the basis trade assessment (long, short or neutral) and the implied repo comparison, and to follow with detailed analytics tables.

The full report has five parts: a future summary table, analytics for the cheapest-to-deliver (CTD) bond, a basis calculation table showing gross and net basis and implied repo vs market repo, historical context, and a trade recommendation of long basis, short basis or neutral. The officer reads the opening assessment and turns to the basis calculation table when questions come.